**How to switch a tutoring app into hint mode mid-session with the Claude API (TypeScript)**

A tutoring application starts every session with the same long instructions. Twenty turns in, the application decides that the learner should get hints and no more full solutions. These steps make that change without disturbing the prompt cache.

1. Leave the standing instructions in the top-level `system` parameter of `client.messages.create`. That parameter takes a string or an array of text blocks. Use the array and mark the block with `cache_control: { type: "ephemeral" }`.
2. Do not edit that text. Prompt caching is a prefix match, so a changed byte invalidates everything after it.
3. Append a `{ role: "system", content: ... }` entry to `messages`. This is a mid-conversation system message. It carries operator authority and keeps the cached prefix intact.
4. Send it with the regular method. No beta header is needed.

```typescript
const response = await client.messages.create({
  model: MODEL_ID, // must support mid-conversation system messages
  max_tokens: 16000,
  system: [
    { type: "text", text: STABLE_SYSTEM, cache_control: { type: "ephemeral" } },
  ],
  messages: [
    ...history,
    { role: "user", content: userMessage },
    { role: "system", content: "Hint mode enabled - give one hint, not the solution." },
  ],
});
```

Position matters. The entry has to come right after a user message, or after an `assistant` message that ends in server-tool use. It has to close the array or have an `assistant` turn behind it, and it can never be `messages[0]`. In the code above it follows the learner's message and comes last, which satisfies all three rules.

Support depends on the model. One that lacks the feature answers with a 400 error reading `role 'system' is not supported on this model`.